A financial modeling manager wants her team's modeling skill to appear when they use the Claude add-in in spreadsheets, and a different set of tools when they build slide decks. She asks the developer whether the same person can get different results in different Office programs.

They can. The Python reference bootstrap server for Claude in Office, in Anthropic's `anthropics/financial-services` repository, lets rules be scoped per Office host, meaning the program in which the add-in runs. A rule in the `RULES` table of `config.py` takes an `"app"` value:

```
"app": "word" | "excel" | "powerpoint"
```

The server parses the host from the `X-Claude-User-Agent` header that the add-in sends, such as `claude-word/1.0.0`. The developer scopes one rule to `"excel"` and another to `"powerpoint"`, minding that the first matching rule wins.